On his first day with a Zoom Team Chat bot project, Kofi copies the settings file by hand and suspects that he has left a line out. He wants a quick way to see which values are absent.

The Team Chat troubleshooting guide in the partner-built Zoom plugin for Claude (anthropics/knowledge-work-plugins) includes a credential check called `verify-setup.js`. It treats five environment variables as required and reports any that are missing:

```javascript
require('dotenv').config();

const required = [
  'ZOOM_CLIENT_ID',
  'ZOOM_CLIENT_SECRET',
  'ZOOM_BOT_JID',
  'ZOOM_VERIFICATION_TOKEN',
  'ZOOM_ACCOUNT_ID'
];

console.log('=== Credential Check ===');
required.forEach(key => {
  const value = process.env[key];
  if (!value) {
    console.error(`❌ Missing: ${key}`);
  } else {
    console.log(`✅ ${key}: ${value.substring(0, 10)}...`);
  }
});
```

For each variable that is set, the script prints the first 10 characters of its value. It checks presence only, so Kofi still needs to compare the values with those in Zoom Marketplace.